A courier company's dispatch chat runs on Claude Haiku 5.5 and optimizes delivery routes in a job that takes minutes. Dispatchers complain that when they ask something just as the job finishes, the reply sometimes addresses the question and skips the new routes.

The application uses async tools on the Claude API, so the route output arrives as a late result, a second `tool_result` block for a call first answered as running. It has been bundling that result with the dispatcher's text. Claude Haiku 5.5 disregards a late result more often when the user's text is in the same message.

For this model, the application splits the two:

1. It sends the ready result in a request of its own.
2. It receives Claude's response.
3. It sends the dispatcher's text in the next request.